A streamed Claude API response can go quiet for minutes while Claude generates a large tool argument, such as a document, a code block or a file's contents. A parameter of 20K tokens is enough to cause such a multi-minute gap. The cause is the API's default handling of tool input: each parameter is buffered and validated in full, and only then are its `input_json_delta` events emitted. Short inputs such as `{"location": "Paris"}` pass through the same buffering without a noticeable pause.